Someone who wants to bring Salesforce into Claude can start at the Claude marketplace on claude.com, where an "Add to Claude" link is available on the relevant listing. That entry carries the tagline "Sell, serve, and operate at scale with Salesforce," and its name is simply Salesforce: the Salesforce connector, built around the Salesforce MCP Server.